**Lecture notes: one stop, different timing**

Topic: Claude Managed Agents sessions with async tools (beta, header `managed-agents-2026-04-01`), where the agent starts scripts that make tool calls, some of which wait on the developer. The stop under study is an `exhausted` error from outside a model request, meaning a `session.error` whose `retry_status` has the type `exhausted`.

**1. The ordinary rule.** Among the stops on the primary thread, this is the only one after which the developer's next message ends scripts. A refusal, `billing_error`, the tool use and compaction limits, and other `exhausted` errors from a model request all leave scripts open after a message, and at the budget the message gets a 400 error. The message ends scripts only if it comes before the thread goes idle, and it spares a script that waits only on the developer.

**2. The restart case.** The same stop can occur while the server starts to run a thread again, on any thread. An answer or message can therefore be followed at once by an idle thread. The rule in point 1 doesn't apply here.

**3. Restart after the final answer.** Suppose the developer answers the last waiting call and the error strikes. The idle event has `retries_exhausted` while scripts remain open, and the server ends them all at the thread's next run.

**4. Restart on a `running` thread.** When the error comes after the server resumes its work on a `running` thread, the result matches point 3. Scripts that wait on the developer get no exemption and end with the rest.

**5. The remaining case.** If the thread was at `requires_action` and a call still waits, it goes idle with `requires_action` again and keeps its scripts.